**claude.ai or the API for changing a Claude Tag Bundle's GitHub repos? How do I choose?**

Decide by how often the change happens. For a one-time change, edit the Bundle in claude.ai. Use the Bundle repositories endpoints of the Claude Tag API (beta, Claude Enterprise organizations only) in these cases:

* A pipeline grants or removes a team's repositories.
* You keep the list of repositories that Claude can use from Slack under version control.
* Claude should read a repository without writing to it.

Suppose that your onboarding pipeline gives each new team its repositories: that fits the API. If you automate, remember that an update replaces each list you send, so a repository that someone added in claude.ai after your last read is removed when your list omits it.